All the code at a payments firm is carefully reviewed, yet when an auditor asks a DevOps engineer to prove which commit produced the binary now running, he can't. He wonders whether this gap is a real risk when the source is clean.

Anthropic's guidance "Preparing your security program for AI-accelerated offense" treats it as one and recommends securing the build pipeline. The reason it gives is that an attacker who can inject code between commit and deployment does not need to find a vulnerability.

For a way forward, Anthropic points to the SLSA security framework, which provides a graded path. Its lower levels establish which commit produced which artifact, the very question the engineer couldn't answer. Its higher levels make the build itself verifiable.